Background, plan, risks and open questions, and decisions/FAQ do not appear on every project status page of this kind. Each of these optional tabs is included only when it has substantive content. The standard parts are the overview with success criteria, the workstream sequence view and the persistent "next steps" strip. This is the layout used by Project Artifact, a plugin in the Claude plugin marketplace that publishes its pages as claude.ai artifacts.